**A researcher agent reaches version 4, but its caller uses version 3**

A planner agent was created while its researcher agent stood at version 3, with no version number given in the reference. The researcher has since been edited to version 4, yet the planner still hands work to version 3. This is expected in the Claude Managed Agents beta: an unversioned reference takes the latest version when it is set and stays there. The fix is an update to the planner that makes its `predefined_agents` list, under `subagents` or `workflows`, reference the new version.